**Questions and Answers: Circleback in the Claude Marketplace**

*What does the Circleback connector do?*
It carries context from Circleback into Claude. The Claude marketplace listing for Circleback puts it this way: "Bring context from Circleback into Claude. Search and access meeting notes, transcripts, calendar events, emails, people, companies, and more."

*Is it limited to meeting notes?*
No. Notes from meetings are one item among several. Transcripts, calendar events, emails, people and companies are also named as things a user can search and access.

*How many tools come with it?*
Nine. A tool is a named operation that the connector supplies to Claude.

*Which tool names mention meetings or transcripts?*
Four do: SearchMeetings, ReadMeetings, SearchTranscripts and GetTranscriptsForMeetings. The last of these mentions both.

*Which names refer to calendars and email?*
SearchCalendarEvents and SearchEmails, which echo the calendar events and emails in the connector's description.

*What are the other three tools?*
They are FindProfiles, FindDomains and SearchSupportArticles. Together with the four meeting and transcript tools and the two calendar and email tools, they complete the set of nine.

*Where is the connector found?*
Circleback is listed in the Claude marketplace on claude.com, under the tagline "Search and access context from meetings." The listing includes an "Add to Claude" button.